**A test for which logins may exist in Claude's browser profile**

Would you hand Claude this account's data, and let it act as this account? If the answer is no, the account must stay signed out of any profile that Claude's browser uses. Script executed in a page inherits that page's cookies, storage, and signed-in sessions, so a logged-in account is open to it. In the beta browser toolset of the Claude Python and TypeScript SDKs, the call that executes such script with the page's own authority is `javascript_exec`.